Support staff at a pet-insurance comparison site paste bare session IDs into chat and ask engineers what the assistant did. An engineer would rather log something clickable. Every Claude Managed Agents session has a trace at `https://platform.claude.com/workspaces/default/agents/sessions/` followed by the session ID, so the Java service can print the link right after `client.beta().sessions().create(...)` returns `session`:

```java
System.out.println("Trace: https://platform.claude.com/workspaces/default/agents/sessions/" + session.id());
```

The `default` segment is correct only when the API key belongs to the Default workspace. This company's key lives in a different workspace, so the engineer replaces `default` with that workspace's ID before shipping the log line. The rest of the address stays the same, with `session.id()` supplying the last part.